A dependency-upgrade assistant for small web agencies starts up, lists its folder, and reports that it has no code to patch. The developer assumed that the client's GitHub project would already be there.

The assistant uses Claude Managed Agents, a beta feature, in a self-hosted sandbox, which is a sandbox launched on the developer's own infrastructure. Anthropic doesn't mount a GitHub repository into that kind of sandbox, so bringing in the code is the developer's job.

The fix has two halves. At session creation, the developer passes a reference to the wanted code, such as a commit SHA, in the session's `metadata` field. Then the spawn script or the `--on-work` handler (the script that `ant beta:worker poll --on-work` calls for claimed work) retrieves the session with `GET /v1/sessions/{session_id}`, reads the SHA from `metadata`, and stages that revision into the working directory before any tool runs.